An expense-tracking product checks budgets one employee at a time, and its developer wants Claude to run all the lookups from a single script. Her existing lookup tool is defined with `strict: true`, and she plans to reuse the definition unchanged.

The script approach is programmatic tool calling on the Claude API: Claude writes code that calls your tools within a code execution container, using tool version `code_execution_20260120` or later. It suits the workload because one script can run every lookup and return only the employees over their limits.

Her definition needs an edit first. The `strict: true` setting belongs to structured outputs, and programmatic calling does not support tools that carry it. For the lookup tool to be called from code, she removes `strict: true` and lists the code execution version as a caller:

```json
"allowed_callers": ["code_execution_20260120"]
```